Who decides how much Claude Opus 4.6 thinks about a request? The model does, and the effort parameter steers it, starting from a default of `high` on the Claude API. This arrangement is called adaptive thinking. Older code that sets the amount manually with `budget_tokens` relies on extended thinking, which is deprecated on this model.